Cataloguing a donated brochure, a museum volunteer named Yuki wants to record who made the PDF and what it is called. She also notices that its first page is sideways.

Both jobs appear in the `pdf` skill of the research-agent demo in anthropics/claude-agent-sdk-demos, using pypdf. Document metadata comes from `reader.metadata`, which has the attributes `title`, `author`, `subject` and `creator`. To turn a page, `page.rotate(90)` rotates it 90 degrees clockwise, and the page is then added to a `PdfWriter` and saved.

```python
from pypdf import PdfReader, PdfWriter

reader = PdfReader("input.pdf")
meta = reader.metadata
print(f"Title: {meta.title}")
print(f"Author: {meta.author}")

writer = PdfWriter()
page = reader.pages[0]
page.rotate(90)  # Rotate 90 degrees clockwise
writer.add_page(page)

with open("rotated.pdf", "wb") as output:
    writer.write(output)
```

This code adds only page 0, so `rotated.pdf` contains just the corrected first page.